"Anything going to a client needs a human check first" closes a sample instruction for having Claude answer company questions in Slack. Earlier lines cover conflict and doubt: disagreeing sources are settled by checking the code, after which the current answer is given and the stale doc flagged, while uncertainty is stated openly with the owner tagged. Answers come from code, docs and past threads with links, and decisions reached in a thread get written to a designated docs location. The Claude Tag guide for startups supplies this text as the starter instruction for its "Company brain" use case.